Without any configuration, a Claude Desktop session on an LLM gateway asks the model provider for the Auto mode review, because the relevant key counts as on when nobody has set it. Switching it off doesn't stop the request permanently: Claude Desktop 19.9903.1 and later versions ask the provider regardless after Claude Code's built-in safety check ends for all organizations on February 16, 2027. The key is `inferenceGatewayAutoModeServerChecks`, and its label is **Server-side Auto mode checks**.